**Worked example: reading source labels in Enterprise Search output**

The README of Enterprise Search, a plugin in Anthropic's knowledge-work-plugins repository, illustrates a search with the question "What did we decide about the API redesign?" Claude searches the connected tools, and the example shows these results:

```
~~chat: #engineering thread from Tuesday with the decision
~~email: Follow-up email from Sarah with the spec
~~cloud storage: Updated API design doc (modified yesterday)
```

Each line opens with a label in the form `~~category`. In the plugin's files, such a placeholder stands for whichever tool the user has connected in that category. The plugin uses these references extensively as source labels in search output. They are intentional: each one is a dynamic category marker that resolves to the connected tool.

**Resolving the labels with the included servers.** Suppose a team uses the servers that come included with the plugin. The chat category includes Slack, so `~~chat:` resolves to Slack. Microsoft 365 is the included server for both email and cloud storage, so `~~email:` and `~~cloud storage:` both resolve to it. Microsoft 365 is also included for a third category, `~~office suite`, which does not appear in this example.

**Resolving the labels with other tools.** A second team might connect Microsoft Teams or Discord, the other options listed for chat, and `~~chat:` would then resolve to that tool. Any other chat tool with an MCP server could fill the role as well. If the team connected Dropbox, the other option listed for cloud storage, `~~cloud storage:` would point there. Google Workspace is the corresponding alternative for the office suite, while email has no other options listed.